**Who can change an organization's seat allocation**

Getting more or fewer seats for a Claude for government organization depends on who manages its billing account (the pool that funds it). Where that is the tenant administrators, an owner has to ask one of them. Where the organization manages the account itself, a Primary Owner can make the change. In both cases the current allocation is displayed on the Billing page under **Seats**.